Subtitles from a film-translation tool on the Claude API already score close to the best its eval can award. The studio's developer still wants to tune the prompt, and asks whether the remaining gap is even measurable.

That gap is called headroom: the eval's ceiling minus its baseline score. With a ceiling of 100% and a baseline of 94%, headroom is 6 points. It belongs next to two other numbers. One is the noise floor, about `1/sqrt(n·R)` for a pass-rate with n cases and R repeated runs. The other is the smallest improvement the studio would actually ship on. The eval is too noisy for the decision when the noise floor exceeds either number. At 100 cases × 2 reps the floor is about ±7 points, larger than this headroom, so she should state that plainly, with the numbers, before tuning begins.